Questions about OAuth flows, scopes or token handling in the Model Context Protocol (MCP) go to the Authorization IG, where IG stands for interest group. This holds even when such a question arises in a scientific or engineering workflow, because "Authorization and identity mechanics" is one of the items that the charter of the MCP Scientific Computing Interest Group marks as out of scope.